Dispatchers at a field-service company ask an assistant to reschedule a day of repair visits. Claude checks technician calendars, parts stock and drive times in a long chain of tool calls, and the panel stays blank throughout. The dispatchers want one line per step, and they have no wish to read paragraphs of deliberation. Both needs match progress updates on Claude Platform: an agent interface that goes quiet during long runs of tool calls, and a status line for each step with no reasoning on screen. Progress updates are short notes that Claude writes between tool calls on supported models, `claude-opus-5-6` among them. On the Messages API, set `thinking.display` to `"updates"`, send the `thinking-display-updates-2026-08-18` beta with each request (the setting is in beta), and show every thinking block that has text.